**Q: I'm working up a case and need a timeline, a deposition outline and part of a brief. What in Claude for Legal covers those?**

Three agents in the `litigation-legal` plugin of Anthropic's Claude for Legal match those tasks. The Chronology Builder builds or updates a chronology from declared sources and uploads. Deposition Prep builds a deposition outline tied to case theory, with documents and impeachment. The Brief Section Drafter drafts a brief section in house style, consistent with case theory.

```
/litigation-legal:chronology
/litigation-legal:deposition-prep
/litigation-legal:brief-section-drafter
```

The chronology, outline and brief section are all drafts for attorney review. The attorney using the plugin, not the plugin or Anthropic, is responsible for the legal positions taken in the work product.